Before approving a change ticket, the infrastructure lead at a scuba-course booking site wants a reason. A developer has asked to switch on an account-wide AWS identity setting so that Claude can write dive-site descriptions, yet nothing in the application code requests a token.

The token request happens on the server side. The Claude Platform on AWS gateway calls `sts:GetWebIdentityToken` to mint a JWT (JSON Web Token), then forwards that JWT to Anthropic, which operates the inference stack. That STS capability is called outbound web identity federation, and every AWS account has it disabled by default, so finding it off is normal. While it stays off, every request returns "Outbound web identity federation is disabled for your account". The lead can approve a one-time step for the account:

```bash
aws iam enable-outbound-web-identity-federation
```